**Can I drop my scanned paper statements into the Claude Financial Data Analyst? It says it takes PDFs.**

Scanned PDFs won't work. Anthropic's Claude Financial Data Analyst quickstart accepts PDF documents only when they are regular PDFs containing text, and its README states that scanned documents are not supported. PDF is one of three upload categories in the app. The second is text and code files, with .txt, .md, .html, .py and .csv given as examples of a longer list. The third is images. So a report exported as a text PDF or a table saved as .csv fits the supported formats, while a PDF made by scanning pages does not.